**Q: I added an MCP connector after setting up our clinic in the legal-clinic plugin. I believe I can refresh the integrations without losing my supervision settings. Correct?**

Correct. Run the legal-clinic cold-start-interview skill from Anthropic's claude-for-legal repository with the `--check-integrations` argument:

```
/legal-clinic:cold-start-interview --check-integrations
```

This re-runs only the integration-availability check from Part 0 of the interview, which covers Clio and document storage. It updates the `## Available integrations` section of `~/.claude/plugins/config/claude-for-legal/legal-clinic/CLAUDE.md`. The role, ethical preconditions, supervision style and practice-area templates are left untouched. The argument is meant for exactly your situation: use it after adding or removing an MCP connector.